**We've got a wish list for our Claude integration: log traffic, retry our own way, annotate requests, and try another model when one is declined. Four tools or one?**

One mechanism covers the list: Anthropic SDK middleware, also called an interceptor. It runs your code before the HTTP client sends a request and after the HTTP client receives the response, and it is intended for cross-cutting concerns. Logging, custom retries, request annotation, and a fallback model for declined requests are all in that group.

For the last item, the SDK includes a refusal-fallback middleware. When a request sent through the beta messages client (`client.beta.messages` in Python) is declined with `stop_reason: "refusal"`, it resends the request to a fallback model. Plan for repetition too: middleware runs again on each of the SDK's automatic retries.